Checking the sent status of an event's emails in Zoom Events, and listing the event's email types, are the two APIs grouped under the permission to view emails for an event. Among Zoom's classic OAuth scopes, as catalogued by the Zoom plugin in the `anthropics/knowledge-work-plugins` repository, that permission comes in two forms with matching API lists, `zoom_events_email:read` and `zoom_events_email:read:admin`.